**Q: In the unanticipated problem definition used by the template in Anthropic's clinical-trial-protocol skill, unexpected compared to what?**

The example text in `FDA-Clinical-Protocol-Template.md` (anthropics/healthcare repository) gives the definition of the Office for Human Research Protections (OHRP), which judges whether an incident, experience or outcome is unexpected in terms of its nature, severity or frequency. Two reference points apply. The first is the research procedures described in protocol-related documents, such as the research protocol approved by the Institutional Review Board (IRB) and the informed consent document. The second is the characteristics of the participant population being studied. Being unexpected is one of three criteria, all of which must be met.